Consider a PHP job that submits `row-1` and then `row-2` in a Claude API Message Batch and assumes the first result belongs to `row-1`. That assumption can attach an answer to the wrong row, since `resultsStream()` in the Claude PHP SDK may deliver `row-2` first. Matching has to use the identifier carried on each result, which the SDK exposes as `$entry->customID`.

```php
$rows = ['row-1' => 'first input', 'row-2' => 'second input'];

foreach ($client->messages->batches->resultsStream($batch->id) as $entry) {
    $input = $rows[$entry->customID];
}
```